"Command not found," reports a thread in Hana's Claude project when it tries to run the image converter her build depends on. The tool is on her workstation, and she has started opening each task with "first install the converter."

Projects, in public beta on Pro, Max, Ultra, Team and Enterprise plans, have Claude start a thread for each task. A cloud thread, one that runs as a cloud session, doesn't have tools installed only on Hana's machine. Every new cloud thread starts in the project's cloud environment, and that environment has a setup script that installs things before Claude starts.

Command-line tools and packages belong in that setup script. Hana adds the converter's installation to the setup script of the environment her project uses. Cloud threads use a default environment until one is picked, so she checks the selection in **Project settings > Environment**.